Quantities recorded in different units must not be quietly added together in Anthropic's claude-for-manufacturing plugin; the difference gets flagged instead. That is rule 5, which version 6 of the plugin's consolidated dataset contract (in anthropics/claude-plugins-official) applies to its quantity columns. A number therefore travels with its unit. Wherever `qty` appears, a unit of measure must be stated in `uom`, and no skill may infer it. Wherever a standard cost, purchase order cost or sales price appears in `amount`, an ISO 4217 code must accompany it in `currency`.